**Letter to a new teammate who was asked to "find us a faster Claude model"**

You have inherited the research agent and a request to speed it up. Here is how I would approach the model comparison.

Start by fetching the current Claude model lineup, and look up the list as well as down. The instinct is to go smaller, but a more capable model sometimes needs fewer turns to complete the job. If you include one, work out what it adds per task, since that amount counts against our cost limit.

Do not just paste a new model name into the request and start a stopwatch. Trying another model is a migration: each candidate can have breaking changes, and those need to be applied before timing so that the candidate runs the way it would ship. A test runner or a flag is the place for that. Save the full migration for whichever model we then move to.

Be careful about which clock you read. Time to first token (TTFT) is the wait for the model's first token, and users do not necessarily see anything at that moment. A model that thinks before its first output puts text on the screen later, even if it wins on TTFT.

For the decision itself, report seconds per completed task on our eval, with output tokens per task in the next column. A faster model isn't automatically a faster task, and the token column shows when a quick model is losing time by writing more.